**Q: First time here. I clicked "Log in" in the Claude add-in for Excel and got a code. What's it for?**

The Claude for Microsoft 365 add-in shows that code and opens a browser page where you confirm it. If no page opens, select "Continue in browser". To join an organization managed from the Enterprise Admin Console, follow what the page shows:

- If it asks you to sign in to Claude, use your work email.
- If it displays the add-in's code, select "Connect".
- If it asks for a code, enter the add-in's code and select "Connect".
- If it then asks for an organization, pick yours, which shows "Enterprise 3P" under its name.

When the page's code differs from the add-in's code, close the page and tell your admin.